# The Five Caption Presets of the QuickDesign CLI Compared

The command `quickdesign video subtitle`, documented in the quickdesign skill in anthropics/claude-plugins-community, offers five presets through `--style`. A preset fixes the font, colors, position and pacing of burned-in captions. When `--style` is left out, `default` applies.

| Preset | Font | Size | Weight | Text | Highlight | Stroke | Position | Words per line | Animation |
|---|---|---|---|---|---|---|---|---|---|
| `default` | Montserrat | 65 | bold | white | yellow | 2 black | bottom | 5 | on |
| `tiktok` | Montserrat | 100 | bold | white | purple | 3 black | bottom | 1 | on |
| `minimal` | Inter | 60 | normal | white | none | 1 black | bottom | 8 | off |
| `karaoke` | Montserrat | 80 | bold | white | yellow | 2 black | center | 3 | on |
| `reels-pop` | Bebas Neue | 110 | black | yellow | red | 4 black | center | 1 | on |

Three presets share bold white Montserrat and differ in scale and purpose. `default` is the balanced choice for most content, `tiktok` serves UGC (user-generated-content) creator videos and vertical reels, and `karaoke` is meant for music and lyrics.

The remaining two sit at opposite ends. `minimal` has the smallest text, is the only one without animation or a visible highlight, and suits editorial, brand and professional ads. `reels-pop` has the largest text and thickest outline, for punchy hooks that grab attention.

The words-per-line column lines up with the scale of the `--words-per-line` flag: 1 means single-word captions in the TikTok manner, 3 means a phrase, and 8 to 12 means a whole sentence. So `tiktok` and `reels-pop` show one word, `karaoke` a phrase, and `minimal` a sentence.